Calls to Claude Models on Google Cloud (Anthropic managed) fail when the calling project lacks the service that serves the API. Enablement is per project, so switching it on in one project doesn't cover calls made from another. The same service is also where the product's IAM permissions are defined. When a project's requests don't go through, look among its enabled services for `claude.googleapis.com`.